A provisioning job that invites people to a Claude Enterprise (claude.ai) organization and also creates groups touches two families of Admin API endpoints, so its Enterprise Admin API key needs two scopes. Sending or withdrawing invites and changing or removing members are `POST` and `DELETE` calls covered by `write:members`. Creating, renaming or deleting groups are `POST` and `DELETE` calls covered by `write:rbac_groups`. Giving someone the `managed` role (permissions granted through group-attached custom roles) takes the pair together.